A `cd` or an `export` in one bash call does not carry into the next in Anthropic's orchestration mode example (Python SDK, Claude API, `claude-opus-5-6`), since every command gets its own new subshell. The example accepts this to stay easy to read. Production code should differ: keeping one long-lived shell lets the working directory, the environment and the `restart` action follow their documented behavior. The persistent session being skipped is the one described by the contract of the `bash_20250124` tool.